**Two MCP Registry listings, one URL**

Ingrid maintains a transit-timetable Model Context Protocol (MCP) server. One morning she discovers a second listing, under someone else's name, that points to the same endpoint as hers. She had believed that listing first locked in the address.

In the MCP Registry, which is in preview, several server names can reference one remote URL. An existing listing does not reserve its URL, and it does not stop another publisher from listing that URL under a namespace they control. A namespace is the part of the server `name` that the Registry verifies at publishing.

The shared address gives neither side power over the other. Pointing at the same URL grants no permission to publish, edit, or change the status of another publisher's listing. The other publisher gains no rights over Ingrid's entry, and she gains none over theirs.